A session for the commerce-agents shopping agent on Anthropic's Managed Agents needs two things besides the agent: an environment, and a vault holding the credential of the business's MCP server. The platform matches the vault entry to the manifest's server by URL. The session is created by posting this body to `https://api.anthropic.com/v1/sessions`:

```json
{"agent": "<AGENT_ID>",
  "environment_id": "<ENVIRONMENT_ID>", "vault_ids": ["<VAULT_ID>"]}
```

After that, the app posts `user.message` events to the session and reads its event stream.